**Q: Cheapest path to a new EFS bucket is changing the bucket in the CloudFormation stack we already have and redeploying, right?**

No, and that shortcut cuts Anthropic off from data it still needs to reach. With Enterprise Frontier Safeguards (EFS, in beta), updating the existing stack to point at a new Amazon S3 bucket makes Anthropic lose access to the old bucket while your data is still sitting there. Leave the original stack untouched and create the new bucket with a stack of its own. Terraform users follow the same principle with directories: the new bucket gets a folder of its own. Once the new bucket is connected, select it in each workspace that uses the old one and save.